`2026-10-21` is the Claude API version in which an API key and an authentication token share one header. Because of that, an Anthropic SDK client built for this version holds a single credential. Earlier SDK releases worked differently: when a client had both a key and a token, the C# SDK v12, the Go SDK v1 and the Java SDK v2 sent both, each in its own header.